A Terraform configuration that needs to look up an Anthropic environment does not need separate lookups for cloud and self-hosted setups. Both are represented by one unified Environment resource, and one data source reads it: `anthropic_beta_environment`. That data source ships with the Anthropic Terraform provider, whose only official source address is `anthropics/anthropic`. The provider is beta pre-release software, currently in public beta, so later versions may bring breaking changes.